A language-tutoring app is pinned to one version of the Anthropic Java SDK until the next release cycle. A new Claude model came out after that version, and the developer can't find a constant for it. She assumes the list of models is fixed until she upgrades.

It isn't fixed. The SDK's enum-like classes, such as `Model` and `AnthropicBeta`, are not closed Java `enum` types. Each has an `of(String)` factory method that accepts any string, so a model name or a beta header released after the installed SDK version can still be passed:

```java
import com.anthropic.models.beta.AnthropicBeta;
import com.anthropic.models.messages.Model;

Model model = Model.of("some-new-model");
AnthropicBeta beta = AnthropicBeta.of("some-new-beta-2026-01-01");
```

Both strings here are placeholders. She substitutes the new model's real name in `Model.of(...)`. If the app later needs a beta header, the value that enables a beta feature, `AnthropicBeta.of(...)` works the same way.